**Q: We finished Enterprise Managed Auth support, but I worry customer admins won't know where to click in our product. Can Claude point them to our instructions?**

Yes. Publish a setup guide that walks administrators through your admin settings, including how to enter a Claude issuer URL, which identifies a Claude organization as a trusted signer of identity assertions. Then add the guide's URL to your connector's directory listing. Once it's there, Claude shows the link during auto-connect setup.

Auto-connect is Claude's name for Enterprise Managed Auth, the Team and Enterprise plan feature that connects an organization's users to your MCP server without sending each one through an OAuth consent screen.